`client.messages.with_raw_response.create(...)` sends a Claude API request from the Anthropic Python SDK and returns a raw response for code that needs headers or other response metadata. It is called with arguments such as `model`, `max_tokens` and `messages`. The result exposes `raw.headers`, and `raw.parse()` produces the `Message` object that `messages.create()` would have returned.

```python
raw = client.messages.with_raw_response.create(
    model="claude-opus-5-6",
    max_tokens=1024,
    messages=[{"role": "user", "content": "Hello"}],
)
print(raw.headers.get("request-id"))
message = raw.parse()
```